**Q: For the seed documents in the product-legal setup, I should gather ten PRDs, right?**

No. Part 4 of the cold-start-interview skill, in the product-legal plugin of Anthropic's claude-for-legal repository, has Claude ask for ten of your recent launch reviews, and it explicitly says not PRDs (product requirements documents). The seed documents are counsel's own, the ones where you said "here's what I'm worried about" or "this is fine, ship it." You may not have to gather them yourself. If Jira, Linear or Asana is connected, Claude is told to query for tickets with legal review comments or a "legal review" status and pull the last 10-15. Without a connected tracker, you point Claude to a folder or a few documents.